Working in a large repository, Arjun starts his assistant from `services/`. One instruction file sits above him at the repository root, and another lies deeper in `services/payments/`. He sees the root file's guidance at work right away and wonders whether the deeper one is broken.

Claude Code treats the two directions differently. CLAUDE.md and CLAUDE.local.md files, the markdown files that give Claude persistent instructions, are loaded at launch when they sit in the directory hierarchy above the working directory. Files in subdirectories load on demand instead.

For Arjun, the root CLAUDE.md is in context from the start because it is above `services/`. The one in `services/payments/` is below his working directory, so its absence at launch is normal behavior and not a fault.